**Our security reviewer asked why Claude Desktop contacts `downloads.claude.ai` when we're on Claude for Government. What comes from there?**

Claude Desktop downloads two components from `downloads.claude.ai`. One is the agent helper, which Chat, Cowork and Code all need. The other is the Cowork workspace, which Cowork tasks and Advanced file analysis in Chat need. The app fetches each component whenever the device does not already have the version that the app needs, so this is not strictly a one-time download at install. Even a device used only for Chat needs the agent helper. The host is on the list of hosts to allow for a Claude for Government deployment, and the offline installer includes both components.